Kwame's IDE extension needs a details popover for a selected conversation: what the user first asked, when the chat began and how much disk space it takes. He had planned to open the transcript file and work these out himself.

With the Claude Agent SDK for Python, v0.1.51 or newer, `get_session_info()` already returns them. The object includes `session_id`, `summary`, `first_prompt`, `created_at` and `file_size`. Two units matter: `created_at` is a timestamp in milliseconds, so it is divided by 1000 before going into `datetime.fromtimestamp()`, and `file_size` is a count of bytes.

```python
from datetime import datetime
from claude_agent_sdk import get_session_info

def show_details(session_id: str, project_dir: str) -> None:
    info = get_session_info(session_id, directory=project_dir)
    print(f"Session: {info.session_id}")
    print(f"Summary: {info.summary}")
    print(f"First prompt: {info.first_prompt}")
    print(f"Created: {datetime.fromtimestamp(info.created_at / 1000)}")
    print(f"Size: {info.file_size:,} bytes")
```

Here `project_dir` is the `cwd` that the conversation ran under.